**Pull Request Description: Move the Support Agent's Primary Model to Claude Sonnet 5.5 (Claude Managed Agents)**

**Why**

Our support agent on Claude Managed Agents needs current promotion rules partway through a session. There are two sources of system-level instruction. The `system` field on the agent definition is the top-level system prompt, and it is locked for the life of a session. The `system.message` event adds further context mid-session as a `role: "system"` turn on top of that prompt; it has no ability to swap the prompt out. Since promotion rules arrive after a session starts, `system.message` is the tool we need.

Our attempts to send it failed with the validation error `model_does_not_support_mid_conversation_system`, because the agent's primary model was Claude Sonnet 5, which does not support the event.

**What changes**

- The primary model moves from Claude Sonnet 5 to Claude Sonnet 5.5. Support in the Sonnet line begins at 5.5. Claude Opus 4.8 and later and Claude Haiku 5.5 were the other candidates within the Opus, Sonnet and Haiku lines.
- Permanent rules stay in `system`; only the time-sensitive promotion text travels as `system.message`.

**What does not change**

The refund-lookup subagent keeps its current model. The support check reads the primary model alone, because a `system.message` lands only on the primary thread and subagent models are not considered.

**For reviewers**

Please check that nothing in the promotion text assumes the base prompt has been removed, since both remain part of the session's system context. Also check that no promotion instruction was written for the subagent, as its thread does not receive the event.